`client_secret_basic`, `client_secret_post` and `none` are the three nested schemas under `items.auth.mcp_oauth.refresh.token_endpoint_auth` in the `anthropic_beta_vault_credentials` data source, which the Anthropic Terraform provider (public beta) uses to list a vault's credentials. They belong to the refresh token configuration of an `mcp_oauth` credential. The schema documentation gives each of the three a heading but lists no attributes beneath any of them.

```
items.auth.mcp_oauth.refresh.token_endpoint_auth
  client_secret_basic   (no attributes listed)
  client_secret_post    (no attributes listed)
  none                  (no attributes listed)
```